A restart can interrupt a turn, and a later turn may continue it. The TypeScript Agent SDK explains why such a turn is a continuation through a string on the final result message, `SDKResultMessage`. The string is optional, and it can appear whether the result has `subtype: "success"` or one of the error subtypes. Its field name is `resume_reason`.

```typescript
resume_reason?: string;
```